**`thinking` and `effort`: cache cost by tier**

`thinking` and `effort` are request settings whose prompt-cache cost on the Claude API depends in part on the model. Of the three cache tiers, a top-level change affects:

- messages: invalidated on every model
- tools and system: invalidated on models that render the thinking configuration ahead of tools and system, kept on the others

The way to avoid this loss is to pin both settings for each route of the application and keep them constant from request to request.